The pricing method for Anthropic's SWE-bench Pro subset (a 482-problem coding benchmark used to compare Claude models on cost and score) mirrors how a customer's organization is metered on Claude Platform. For every request in a run, the prior prompt is counted as a prompt cache read, and the new tokens are counted as a 5-minute cache write. The token counts come from the usage records of the runs themselves, and the resulting costs were checked against a customer ledger.